# Troubleshooting: credentials for Claude Managed Agents on Amazon Bedrock

**Symptom.** A Python program that calls Claude Managed Agents (beta) on Amazon Bedrock can't obtain or use the credentials of its IAM role.

**Check the client.** Claude in Amazon Bedrock (`bedrock-mantle`) uses one SDK client, and Claude Managed Agents uses another. Bearer tokens and model IDs from `bedrock-mantle` don't work with Claude Managed Agents. The correct Python client is this one:

```python
from anthropic import AnthropicBedrock

client = AnthropicBedrock()
```

`AnthropicBedrock` reads the default AWS credential chain and directs Claude Managed Agents traffic to `https://bedrock.{region}.amazonaws.com/anthropic`.

**Check the environment.** If `AWS_BEARER_TOKEN_BEDROCK` is still set from earlier work, unset it so that requests get signed with AWS credentials. Confirm that those credentials belong to an IAM role and that `AWS_REGION` points to a region that offers Claude Managed Agents.

**Upgrade the SDK.** When the client can't get your role's credentials, moving to the latest SDK version is the first fix to try.

**Export the credentials yourself.** If the upgrade changes nothing, AWS CLI version 2 can load the credentials of an AWS profile into the current shell. Substitute the name of your profile for `my-profile`:

```bash
eval "$(aws configure export-credentials --profile my-profile --format env)"
```

Two effects follow. Within that shell, the exported credentials win over `AWS_PROFILE`, so changing that variable doesn't switch the identity in use. The exported credentials also expire. At that point, run the export command a second time and restart the program.